A customer success lead keeps walking into kickoff calls without knowing what the salesperson promised. He wants to see how another company passes a closed deal along.

Valence, which works with large employers through its AI coach Nadia, uses Claude Tag (Claude working in Slack) for this. As of Anthropic's Claude Tag guide for startups, dated November 13, 2026, Valence was working to smooth the handoff from sales to customer success. Sameer Bansal, principal AI engineer at Valence, said: "When a deal closes, Tag builds the handoff from the deal history, calls and contract: who’s who, what was promised, what’s customized, and what’s still open. Customer success then reviews it before their kickoff."

At that date Valence was also setting Claude up to brief the team before every quarterly business review. The brief was to cover customer health, open deals, blockers and next steps.